A senior engineer with fifteen years of experience has inherited a mature billing service. He is wary of tools that promise to teach, since he has no use for textbook explanations of loops or recursion. What he lacks is knowledge of this particular project: why it is built the way it is, and which conventions it follows.

The Explanatory Output Style plugin, listed in the Claude marketplace, aims its commentary at exactly that level. The insights it has Claude add to its responses focus on three things: implementation choices specific to the user's codebase, pattern conventions, and design trade-offs. Generic programming concepts are not their subject. After he installs the plugin, the educational points Claude offers while writing code concern his billing service, though the extra output does increase token usage.